An older classifieds site converts every Hindi and Arabic listing to Latin letters before storing it. A developer adding Claude-written listing summaries is about to feed the model that converted text, because the pipeline already produces it.

This conversion is transliteration: writing a language in another script's letters. For optimal results, Claude should receive text in its native script. Claude processes most world languages that use standard Unicode characters, so he can skip the conversion step and send the seller's original Devanagari or Arabic text. With the Python SDK and Claude Opus 5.6:

```python
client = anthropic.Anthropic()

message = client.messages.create(
    model="claude-opus-5-6",
    max_tokens=1024,
    system="Summarize the user's Hindi listing. Respond in Hindi.",
    messages=[{"role": "user", "content": "पुरानी साइकिल बिक्री के लिए, अच्छी हालत में"}],
)
```